**Update Bundle Plugins: position in the list and timing for sessions**

Update Bundle Plugins controls which plugins a Bundle holds, but it can't reorder them. Retained plugins keep their existing order, and added ones come after them in the order you sent. Timing matters too: sessions that start after the update use the new list. A session that keeps running doesn't gain an added plugin and might hold on to a removed one. The endpoint belongs to the Claude Tag API, in beta for Claude Enterprise organizations only.